**Q: When required org settings won't load, my terminal shows a dialog and waits, but my `claude -p` script just dies. Is that expected?**

Yes, Claude Code handles the two situations differently. If the message about being unable to load your organization's settings appears in a dialog titled `Claude Code can't start this session yet`, the dialog closes and the session starts as soon as the settings load, so you don't need to relaunch.

In non-interactive mode, which is what `-p` gives you, and in background sessions, Claude Code prints the message and exits with status 1 instead. Your script stops there, and you run the command again once you've dealt with the cause that the message names.